**Sonnet 5.5, Sonnet 5.6, Haiku 5.5: any platform gaps for safety-classifier refusals?**

One gap. Claude Sonnet 5.6 isn't on Amazon Bedrock's list for Messages API classifier refusals, the HTTP 200 responses with `stop_reason` set to `refusal` that come back when a safety classifier declines a request. Every other platform lists it, including Amazon Bedrock (bedrock-runtime) and Microsoft Foundry (hosted on Azure).

Claude Sonnet 5.5 and Claude Haiku 5.5 have no gaps and are listed on every platform. If you plan fallback (resending a refused request to another model) for Claude Haiku 5.5, note that only client-side fallback and your own retry work with it, and that a refusal has no fallback credit.